**Q: What happens to my report if QuickBooks is mid-sync or my login has lapsed? Will Claude stop and make me reconnect?**

It shouldn't. The report-builder skill in Anthropic's small-business plugin defines a fallback for three QuickBooks conditions: an empty result, a sync-in-progress state and an auth error. In any of them, Claude is told to mark the affected metrics "n/a — QuickBooks unavailable" and continue with the other connected sources. The skill also rules out two responses. Claude is not to retry QuickBooks in a loop, and it is not to ask the owner to reconnect in the middle of the report. The report carries on with what the remaining tools supply, and the missing QuickBooks metrics are labeled.